**GKE 1.36.3-gke.1767000 as the target version for self-hosted Claude Managed Agents**

GKE 1.36.3-gke.1767000 is the version that a Google Kubernetes Engine cluster should reach, where possible, before a new install of the latest self-hosted Claude Managed Agents release. Earlier versions put the install on the `v1alpha1` API of the Agent Sandbox add-on, the GKE form of the controller that the sandbox pods need. On that API, an automatic GKE upgrade can break the sandboxes. The add-on also has a floor: it requires GKE 1.35.2-gke.1269000 or later.